**I assume the Postman connector handles responses as well as requests, with matching operations for each. Is that right?**

Yes. The Postman connector for Claude lists a parallel set of four tools for each kind of object. For Postman requests there are createRequest, updateRequest, deleteRequest and getRequest. For Postman responses the set is createResponse, updateResponse, deleteResponse and getResponse. That gives eight tools across the two groups, and each group follows the same pattern of create, update, delete and get on the connector's listing in the Claude marketplace.